**Field shapes in the Get Bundle Credential example response**

`allowed_hosts` and `path_prefixes` are arrays of strings in the example response of Get Bundle Credential, the beta Claude API endpoint for one credential of a Claude Tag Bundle. `read_only` is a boolean, `last_used_at` is `null`, and `created_at` and `updated_at` are timestamps. These fields appear as:

```json
{
  "allowed_hosts": ["api.example.com"],
  "created_at": "2026-12-09T18:00:00Z",
  "last_used_at": null,
  "path_prefixes": ["/api/v1/"],
  "read_only": false,
  "updated_at": "2026-12-09T18:00:00Z"
}
```